**Q: I've got two tenants to allow in Claude for Government. I figured I'd add one header line per tenant on the proxy, like I do with other headers. Will that work?**

That setup fails. When a request reaches Claude for Government with more than one `Anthropic-Allowed-Tenant-Ids` header (the allowlist of tenants permitted from your network), it is rejected with HTTP 400 and the error code `tenant_restriction_header_invalid`. Send a single header and separate the IDs with commas:

```text
Anthropic-Allowed-Tenant-Ids: umb_00000000-0000-4000-8000-000000000000, umb_11111111-1111-4111-8111-111111111111
```

Duplicates can also arise when a client supplies its own copy, so have the appliance remove any incoming header before setting its own, using a "set" or "overwrite" action instead of "append" or "add".